**Q: TypeScript shape of an MCP tool's `inputSchema` after SEP-2106?**

SEP-2106 (Model Context Protocol proposal, created 2026-01-06, Final) defines the field that describes a tool's arguments like this:

```typescript
inputSchema: {
  $schema?: string;
  type: "object";
  [key: string]: unknown;
};
```

It replaces the earlier definition:

```typescript
inputSchema: {
  type: "object";
  properties?: { [key: string]: object };
  required?: string[];
};
```

Comparing the two, `type: "object"` stays mandatory, an optional `$schema` string appears, and the index signature `[key: string]: unknown` takes the place of the named `properties` and `required` members. That signature is what admits any other JSON Schema 2020-12 keyword, such as `oneOf` or `$defs`. Later protocol changes are not reflected in the SEP, so compare this with the current MCP specification.